Availability of Claude Managed Agents event deltas, the live preview of response text, is beta on four platforms: the Claude API, Amazon Bedrock, Claude Platform on AWS, and Claude Models on Google Cloud (Anthropic managed). The beta header is `managed-agents-2026-04-01`. The feature is not eligible for Zero Data Retention (ZDR), with one exception for self-hosted Managed Agents under Legacy ZDR. Sessions are stateful resources, and their transcripts persist until you delete them.